Biopython is the library that the Binder Gauntlet back-tests used to compute developability descriptors for their 24 public reference proteins. The descriptors were calculated from each sequence and, where one exists, from a structure. For the structure-based values, solvent accessibility was computed by the Shrake–Rupley method with a 1.4 Å probe, counting protein heavy atoms only. Everything on the back-tests page is computed, and no reference protein was assayed for it.